**Provenance metadata for MCP server artifacts**

Provenance metadata covers signed artifacts, build attestations, and SBOMs (software bills of materials). When you choose a Model Context Protocol (MCP) server to run locally, prefer artifacts that come with it. This metadata lets you verify who built the artifact and what is inside it. One useful detail it exposes is which MCP SDK the server uses and at what version, which matters when a vulnerability is announced in an SDK. Such signals identify who you are trusting; they do not prove what the server will do.